**`fast_supported` and `max_tokens` on a newly added model**

Two fields of `models.settings` have special rules when an operator adds a model to a self-hosted Claude Managed Agents server. `fast_supported`, which says whether the model accepts `speed: "fast"`, is required. `max_tokens`, the value used on each model call, defaults to `64000` and can't exceed the model's output limit. Neither the requirement nor that default applies when the new ID is a known model's ID followed by a hyphen and more text.